If `POST /v1/memory_stores/{memory_store_id}/memories` comes back with a 400 error in Claude Managed Agents, check how many beta headers the request set. On the Claude API, Claude Platform on AWS and Claude Models on Google Cloud (Anthropic managed), a memory store call fails this way when it includes both `agent-memory-2026-07-22` and `managed-agents-2026-04-01`. Memory stores are the beta feature for cross-session agent memory. The fix is to swap rather than stack: remove `managed-agents-2026-04-01` from the store call and keep `agent-memory-2026-07-22`.